**Is token-by-token style output possible for subagents in Claude Managed Agents, or do I have to wait for each complete message?**

You can preview a subagent's text as the model generates it. Connect to that subagent's own thread stream, `/v1/sessions/{session_id}/threads/{thread_id}/stream`, and pass `event_deltas[]`. It's the same parameter that the session-level stream at `/v1/sessions/{session_id}/events/stream` accepts.

Which stream you open matters, because a connection previews only the thread it's reading. Setting `event_deltas[]` on the session-level stream will never surface a child thread's previews. If a researcher subagent and a writer subagent are both running and you want to watch each of them live, open two thread streams, one per subagent. Managed Agents is currently a beta feature.